Overnight, a laptop ran out of battery partway through the eval of a Claude-based tool that transcribes old family letters. By morning there was nothing on disk, because the script kept its grades in memory until the last case.

The Claude Platform hill-climbing workflow (`/claude-api hillclimb`), which reruns a fixed eval after each change to an app, avoids this loss through how `results.jsonl` is written. The runner appends a line the moment each case completes. Every pairing of a case and a rep (one repeated run of that case) gets its own line, identified by `prompt_id` and `rep`:

```json
{"prompt_id": "case_01", "rep": 0, "grade": {"pass": 1}}
{"prompt_id": "case_01", "rep": 1, "grade": {"pass": 0}}
```

These rows are shortened; real ones also carry the prompt, `model` and `usage`. After a crash, every line already appended is still in the file.